**`events.list` polling and the `session.status_idled` webhook in production**

The `events.list` polling pattern and the `session.status_idled` webhook are the two options for following a Claude Managed Agents session in production when streaming doesn't fit. They apply where the agent might run for minutes and your handler can't hold a connection open. Polling repeatedly fetches the session's events (`client.beta.sessions.events.list` in the Python SDK), and the webhook is its production counterpart. Note the spelling: the webhook is `session.status_idled`, while the event type found among session events is `session.status_idle`.